# Troubleshooting: dictation in the Claude mobile app is set to the wrong language

**Situation.** You use dictation, the feature in Claude for iOS and Claude for Android that converts your speech into a written prompt, and you want to speak a different language from the one currently selected.

**Where the setting came from.** The app asks for a preferred language the first time you use dictation. That first selection can be changed later in Settings.

**Fix.**

1. In the upper right corner of the app, tap your initials.
2. Select "Speech Input Language."
3. Pick the language you want from the dropdown.

**Check whether your language is supported.** Dictation currently covers 12 languages:

- English
- French
- German
- Hindi
- Italian
- Japanese
- Korean
- Portuguese
- Russian
- Spanish
- Turkish
- Ukrainian

A language outside this list, such as Dutch or Arabic, is not currently available for dictation.

**Keep the beta status in mind.** Support for the eleven languages other than English is in beta. That applies to anyone who switches the setting from English to, say, Korean or Turkish.

**Rule out your plan as the cause.** Dictation is available to all Claude users, whether they are on Free, Pro, Max, Ultra, Team or Enterprise, so no upgrade is needed to get the feature.